**Projects that outgrow ready-made video components**

Processing raw video or audio data, running a custom rendering pipeline, controlling every part of the interface, and building video experiences that depart from the standard are four requirements that rule out Zoom's pre-built web components, known as the Zoom Video SDK UI Toolkit. For a project with any one of them, the partner-built Zoom plugin for Claude (in the anthropics/knowledge-work-plugins repository) advises working directly with the raw Zoom Video SDK instead.